Ben's Python agent delegates database migration design to a subagent. He wants that helper to think harder than routine work calls for, and to explore and plan instead of jumping into changes.

In the Python Agent SDK, `AgentDefinition` has two optional per-agent fields for this. `effort` sets the reasoning effort level and accepts an integer or a named `EffortLevel`: `"low"`, `"medium"`, `"high"`, `"xhigh"`, or `"max"`, where `"xhigh"` falls back to `"high"` on models that don't support it. `permissionMode` sets the permission mode for tool execution within the agent.

```python
from claude_agent_sdk import AgentDefinition

designer = AgentDefinition(
    description="Designs database migrations",
    prompt="Study the schema and propose a migration.",
    effort="high",
    permissionMode="plan",
)
```

The `"plan"` mode has Claude explore and plan. Ben's `permissionMode` is not guaranteed to take hold in every setup, because the subagent inheritance rules decide when it applies.